The owner of a craft pattern business has no legal training. Her listing was pulled after a copyright complaint, she has a call booked with an attorney, and she does not know how to prepare for it.

The `/ip-legal:takedown` skill, from the ip-legal plugin in Anthropic's anthropics/claude-for-legal repository, provides for users like her. Non-lawyer users get a one-page brief for the attorney conversation before the gate clears. The gate is the checkpoint that runs before a final DMCA notice or counter-notice is written. Whether a user is a lawyer is recorded under `## Who's using this` in the plugin's practice profile.

The skill calls the brief particularly important for counter-notices, because they are the step before litigation. Since a counter-notice (`/ip-legal:takedown --counter`) is what would restore her listing, she takes the brief to her attorney first.